Task scope shows up in several of Anthropic's model-specific prompting guides, each with its own wording. The Claude Sonnet 5.6 guide lists unrequested changes. The Claude Sonnet 5.5 guide lists initiative and scope. The Claude Opus 5 guide lists task scope and over-verification. The Claude Fable 5.2 guide, which also covers Claude Mythos 5.2, lists approvals, code ownership and caution that builds up.